An audit nurse at a GP practice in England is collecting free-text notes for a review of referrals. The notes are full of health service numbers, birthdays, home postcodes and contact details, and before picking a tool to mask them she wants to know exactly which kinds it covers.

The Redacta plugin on the Claude marketplace names its coverage. The patient identifiers and personal data that it replaces with labelled tokens include NHS numbers, names, dates of birth, MRNs (medical record numbers), emails, phone numbers and postcodes. NHS numbers get an extra check: Redacta applies Modulus-11 validation to them. Every category on the nurse's list appears there, so she can compare Redacta's stated coverage against the other details in her notes and see whether anything falls outside it.